Storing a failed Claude API call's error type in a database column calls for a plain string such as `"rate_limit_error"`. With the Anthropic PHP SDK, the call is wrapped in `try`, the status exception is caught, and the string is taken one step beyond the `type` property:

```php
try {
    $client->messages->create(...);
} catch (\Anthropic\Core\Exceptions\APIStatusException $e) {
    $failure = ['error_type' => $e->type?->value];
}
```

The expression is `$e->type?->value`, written with the nullsafe operator `?->` after `type` and ending in `value`.